AWS rotated a certificate authority (CA), and Ivan rebuilt his image expecting fresh database certificates. The new image carried the old file. He builds Claude apps gateway from the `examples/gateway/aws` bundle in the `anthropics/claude-code` repository, whose `Dockerfile` copies the AWS RDS certificate bundle into the runtime image.

The bundle's `setup.sh` downloads that file only when it's missing, so a copy left in the build context is reused. After an AWS CA rotation, Ivan deletes the RDS certificate bundle from the build context and rebuilds under a new tag. Because his service is already deployed, he also sets `DESIRED_COUNT` to its task count before re-running the script, or the count resets to 1. The bundle is a working example rather than a supported production deployment.